Criteria, weights and scores for an engineering trade study have a home of their own in the claude-for-manufacturing plugin (GitHub repository anthropics/claude-plugins-official): the trade study matrix, loaded as a separate input by the `trade-study-report` skill. The design variants and the properties measured for them reach that skill through a different artifact, one produced by the `design-space-explore` skill and holding no criteria, no weights and no scores. That artifact is the variant manifest.